**`--nested-model-access` on the self-hosted runner (breaking changes)**

`--nested-model-access`, an option of Claude Code's self-hosted runner, changed twice in two days. In 2.1.347 (December 14, 2026), sessions using it with server-managed settings refused an older Claude Code started inside them; the fix was to update that Claude Code or turn the option off. Version 2.1.348 (December 15, 2026) then made the option work as it did in 2.1.346, with no nested model access under server-managed settings or Anthropic-managed git. Both changes were breaking.